Before importing Claude's quiz questions, a pub-trivia service wants a simple gate: skip the import if too many of the bulk requests failed. The current script reads through the entire output just to add up the failures.

The totals already exist on the Message Batch, the object that the Message Batches API creates for a group of asynchronous Messages requests. Its `request_counts` object, returned by `messages/batches/retrieve`, counts the requests still processing and the requests with each result type. On a newly created two-request batch it looks like this:

```json
"request_counts": {
  "processing": 2,
  "succeeded": 0,
  "errored": 0,
  "canceled": 0,
  "expired": 0
}
```

In Python, one call gets it:

```python
import anthropic

client = anthropic.Anthropic()
message_batch = client.messages.batches.retrieve("msgbatch_01HkcTjaV5uDC8jWR4ZsDV8d")
print(message_batch.request_counts)
```

Once `processing_status` is `ended`, the gate can compare `errored` against `succeeded`.